**Timeline: The Life of a Session in Claude Managed Agents**

In Anthropic's Claude Managed Agents, every run is a session. This is the order in which things happen to one.

**1. Creation.** The session pairs an agent (its model, prompt, tools, and guardrails) with an environment (its execution context) and is given an isolated sandbox instance of its own. The same agent and environment, defined once, can serve many sessions.

**2. First token.** Claude starts reasoning at once while the environment spins up in parallel. If the session never runs a tool, no container is started at all; without this architecture, every session needs one. Anthropic's testing found time-to-first-token cut by roughly 60% at p50, the median case, and by over 90% at p95, the slowest cases.

**3. Work.** The system is built on events instead of request/response. Model calls, tool calls, and results are each appended to a log kept outside the process running the agent, and they stream in as real-time updates.

**4. Idle.** The container is checkpointed. Event history, sandbox state, and outputs are persisted server-side.

**5. Resumption.** Work picks up where it paused, with no database or save-points for the team to manage. History carries over between interactions unless the session is deleted.

**6. Review.** The Claude Developer Console shows the session on a native visual timeline. Because each event was recorded, a developer can scrub through it, open any step, read the raw payload, and examine the transcript in depth.

**7. Between sessions.** Memory and Dreaming draw on the same durability. Dreaming is a scheduled process that reads the persistent session logs, reviews sessions and memory stores, extracts patterns, and curates memories so that agents improve over time from recurring mistakes and user preferences.